Picture a tutoring app in PHP where each student has an ongoing thread with Claude, and the Anthropic PHP SDK retries refused `->beta->messages` calls through `RefusalFallbackMiddleware` because the provider has no server-side fallbacks. Every thread needs its own state object, since that state is scoped to the conversation. The class is `BetaFallbackState` from `Anthropic\Lib\Middleware`:

```php
use Anthropic\Lib\Middleware\BetaFallbackState;

$states[$threadId] = new BetaFallbackState();
$requestOptions = ['fallbackState' => $states[$threadId]];
```

That array is what gets passed as `requestOptions`. Apps built on `MantleClient` or `Foundry\Client` code their own retry.